**Worked example: a sales overview with no data yet**

Suppose an analyst has Anthropic's Data Analyst plugin installed and wants an executive overview, but has no warehouse connected and no file to upload. The request uses the plugin's build-dashboard skill:

```
/build-dashboard executive sales overview with monthly revenue and revenue by region
```

An executive overview with KPI cards (panels showing headline numbers) is one of the uses the skill is intended for. The others are turning query results into a shareable self-contained report, building a team monitoring snapshot, and placing multiple charts with filters in one browser-openable file.

**Data.** Because the request is only a description, the skill's instruction to Claude is to invent a realistic sample dataset matching the described schema. The dashboard has to say that it uses sample data, and Claude is to explain how real data can be swapped in.

**Charts.** Monthly revenue is a time series trend, which the skill maps to a Chart.js line chart. Revenue compared across regions is a category comparison, so it suits a bar chart. Had the analyst asked for each region's share of the total, a doughnut chart would apply when there are fewer than 6 categories. Regional share tracked month by month would be composition over time and call for a stacked bar, while order volume with a rate overlaid would use a mixed bar-plus-line chart.

**Delivery.** The final step is to save an HTML file with a descriptive name, for example `sales_dashboard.html`, open it in the analyst's default browser and confirm it renders correctly. Instructions for updating the data or customizing the dashboard come with it.